**My parser expects a bare JSON array back from the Bedrock session list for Managed Agents, and it chokes. What does the top level really look like?**

It's an object, not an array. A successful (200) response from List Sessions (Amazon Bedrock), the beta endpoint `GET /anthropic/v1/sessions`, holds the sessions in a `data` array next to two pagination cursors, `next_page` and `prev_page`. In the reference example the cursors look like this:

```json
"next_page": "page_N",
"prev_page": "page_N"
```

Cursor values start with `page_` and are opaque, so pass them back unchanged in the `page` query parameter. `next_page` is null or omitted when no more results remain, and `prev_page` is null or omitted on the first page. Make your parser iterate over `data` and tolerate either cursor being null or missing.